To have future headcount reconciliations in Claude Cowork follow your team's standards, spend a few minutes explaining your rules to Claude, for example how you categorize differences (breaks) and what loaded-cost assumptions you use. The work can then be saved as a skill of your own. Look over what Claude produces and save it yourself if it is still unsaved. The prompt that creates it, under the name `/headcount-recon`, is:

```
Make what we've done in this task so far into a skill called /headcount-recon.
```